# The diagnostic report for Claude Desktop on 3P

The diagnostic report is the file to generate first when installing or configuring Claude Desktop on 3P (Claude Desktop on a third-party provider) goes wrong. It's created with Help > Troubleshooting > Generate Diagnostic Report and sent to the Anthropic account team. Conversations aren't included. Log lines can still quote text from a file, a message, or a tool's output, so review the files before sending them.